# Help desk runbook: reading the symptoms after a Claude Science folder wipe

Members of the now-closed Claude Science desktop app may report different losses after IT wipes a folder. Two folders matter: the default data folder (`~/.claude-science/`, or `%USERPROFILE%\.claude-science\` on Windows) and the data directory for the member's work, which may be the same folder or a separate one.

**"I was signed out and my environments are gone."** This matches a wipe of the default data folder. Work stored in that folder is gone as well, even work dating from before a different data directory was set.

**"My separate data directory wasn't touched, but my saved keys fail."** On Windows and Linux, wiping the default data folder leaves custom connectors' sign-ins and the keys and tokens under **Settings > Credentials** unreadable, whatever the data directory's location.

**"I'm still signed in, but my work and connectors are missing."** This matches a wipe of a separate data directory. It deletes the work, the custom connectors, their sign-ins, and the keys and tokens saved under **Settings > Credentials**.

**"Can Anthropic export my folder?"** Anthropic hosts no copy of these local folders, so Org Data Export and Custom Data Retention don't reach them. Anthropic does receive some data from the app, including session transcripts available to Enterprise organizations with the Compliance API enabled.

**Recovery.** The member signs in again if needed and sets up each deleted or unreadable connector or key.

**Prevention.** Before a wipe, members add their work to Claude at claude.ai/move-claude-science and copy other needed files from the data folder.